Inference hooks lets a Claude Enterprise organization check prompts against its policy before Claude responds, using a server that the organization hosts. Two roles can turn the feature on and manage it: Owners and Primary Owners. The compliance team is the group that the feature serves, while enabling and managing it is done by someone who holds one of those two roles.